Every request to the Zoom REST API must be authenticated with OAuth 2.0. That rule opens the authentication-flows guide found in the Zoom plugin's rest-api skill, a partner-built plugin for Claude kept in the knowledge-work-plugins repository that Anthropic hosts on GitHub. A developer who wants complete implementation code, advice on storing tokens or patterns for production use is directed from that guide to the zoom-oauth skill.